**Confirming that a runner image holds the right Agent Proxy CAs**

To prove that a Claude Code self-hosted runner trusts the same certificate authorities (CAs) as the self-hosted Agent Proxy (public beta), compare SHA-256 fingerprints. Print one in a container started from the runner image and one on the proxy's machine, repeating for every CA file:

```bash
openssl x509 -noout -fingerprint -sha256 -in interception-ca.crt
```

Fingerprints of CAs made by the CA script must match. If a TLS terminator is used, get the reference fingerprint for its CA from whoever owns that CA. The files that go into each runner's system CA bundle, one certificate apiece, are `interception-ca.crt` and `serving-ca.crt`.